Picking the AWS account is the AWS prerequisite that comes with a warning. It has to carry customers' traffic, and it can't be an account that already has EFS for the company's own traffic or that has zero data retention, since setup disables EFS and Enterprise Data Controls there and zero data retention could end along with them. The company also needs a role whose permissions include `sts:GetWebIdentityToken` and `sts:TagGetWebIdentityToken`, plus version 2.42.0 or newer of the AWS CLI. These are the AWS requirements for offering Enterprise Frontier Safeguards (EFS) to end customers as a platform on Amazon Bedrock.